Claude Opus 4.7 and Claude Opus 4.8 both default to `high` effort in the API, yet the recommended start for coding and agentic use cases is `xhigh`, which has to be set explicitly. `high` covers most other intelligence-sensitive workloads. On Claude Opus 4.7, `medium` suits cost-sensitive workloads, and `max` is for cases where evals show measurable headroom at `xhigh`. On Claude Opus 4.8, step down to `medium` or `low` only after measuring that quality holds on your evals.